The stream-and-send loop, a shell script that pairs `ant beta:sessions:events stream` with `ant beta:sessions:events send`, suits demos and interactive exploration of Claude Managed Agents (beta). Application code with heavier needs belongs in the SDK rather than in Anthropic's `ant` CLI. Three needs mark the boundary: reacting to `agent.tool_use` or `agent.custom_tool_use` events, reconnecting after the stream drops, and deduplicating streamed events against `events.list`.